# How to move an interactive Claude Code routine into a script

Suppose your routine in the Claude Code terminal interface is to run a team skill, glance at MCP server status, and commit. These steps translate it to non-interactive mode, `claude -p`.

1. **Remove terminal-only commands.** Built-ins such as `/login` run only in the terminal interface and aren't available with `-p`.

2. **Check where each skill comes from.** User-invoked skills and custom commands work when the prompt starts with `/skill-name`. Skills delivered by MCP servers aren't supported in `-p` mode.

3. **Give built-ins their values as arguments.** `/model`, `/effort`, `/fast`, `/color`, and `/rename` take the value directly, for example `/model sonnet`. For server status, send `/mcp` without an argument and Claude Code prints a text summary. Each form follows its command's availability notes.

   ```bash
   claude -p "/mcp"
   ```

4. **Pre-approve the commit.** `--allowedTools` names what Claude may run without a permission prompt:

   ```bash
   claude -p "Look at my staged changes and create an appropriate commit" \
     --allowedTools "Bash(git commit *)"
   ```

   One rule is enough here. Claude reads the staged changes with `git diff --staged`, a read-only command that needs no rule.

5. **Keep the space in the rule.** The flag uses permission rule syntax. Ending the pattern with a space and `*` makes `Bash(git commit *)` match `git commit` whether or not arguments follow. Dropping the space gives `Bash(git commit*)`, which matches `git commit-tree` too.